**Raised the lifetime setting, nothing changed**

*I bumped `token_lifetime_seconds` from 600 to 3600 on my federation rule. Tokens still last 480 seconds. Bug?*

That result is expected if your identity provider's JWT has 240 seconds left when you exchange it. Workload Identity Federation gives the minted Anthropic token the smaller of two lifetimes: the rule's `token_lifetime_seconds` (3,600 seconds by default) and twice the remaining lifetime of the presented JWT. The result is never below 60 seconds.

Twice 240 is 480, which is smaller than both 600 and 3,600, so raising the setting has no effect. The JWT-based bound exists so that an Anthropic token does not outlive its upstream identity by more than a small margin. To get a longer token, present a JWT with more time remaining.